**Q: Giving our helpdesk Identity & Access "Can manage" in Claude Enterprise is low risk, right? I figure it only lets them tidy up groups.**

It is riskier than that. A custom role with Identity & Access set to "Can manage" can create and edit groups and roles, including its own role definition. It can also turn on Owner access (beta), the permission that gives a custom role all of an Owner's admin permissions.

Members holding this level can therefore expand their own access, so reserve it for trusted security and IT administrators. If the helpdesk only needs to see group and role definitions, set Identity & Access to "Can view," which is read-only. As with all admin permissions, it applies only to members whose role is "Custom."